A small studio that makes a game-moderation tool likes a tidy bucket and wants old review files gone after 14 days. Its reviewers sometimes take three weeks to finish, and the developer assumes unfinished items will wait for them.

They won't. The studio uses customer-owned storage on Amazon S3, a part of Enterprise Frontier Safeguards (EFS, in beta) on Claude Platform that uses a bucket in the customer's own cloud account. The setup file's `ReviewExpiryDays` (in Terraform, `review_expiry_days`) is the number of days until Safety Case files and your team's responses expire. A file expires on that schedule even when its review is incomplete, so a 14-day value could expire a file partway through a three-week review. The developer should ask the studio's Anthropic account team before setting any low number. The default is 2,555 days.